**How many rows should a finished round's results file hold?**

*My hill-climbing eval has 40 cases with 3 repetitions each.*

Expect 120. A complete round of `/claude-api hillclimb` writes N×R rows to `vN/results.jsonl`, where N is the number of cases, R is the repetitions per case and `vN` is that round's directory. The second sign of completion is that `vN/summary.json` exists. Check both on disk before you trust the background runner's completion notification, which tells you that the command exited but not that every row was written. If the count falls below 120, launch the same runner command again and it resumes where it stopped.